# Troubleshooting: a managed remote MCP server will not connect in Claude Desktop on 3P

Work through these checks for a remote server defined in the `managedMcpServers` key of Claude Desktop on 3P (third-party).

**Check the transport.** `transport` is required. A remote server uses `http` (**Streamable HTTP** in the in-app configuration window) or `sse` (**SSE (legacy)**), while stdio runs a local command. A policy-only entry never connects, since its job is to set a plugin server's tool policy.

**Check for redirects.** The required `url` must be the server's final HTTPS address. A redirect gets followed only if the sole difference is a trailing slash added or dropped, so replace an address that forwards elsewhere with its destination.

**Check whether the entry was dropped.** Look at the `oauth` object. If it has no `clientId`, it may contain only `scope`, `appendOfflineAccess` and `additionalRedirectReferrerHosts`, in which case the app auto-registers a client. Any other bring-your-own-client member without `clientId` makes the app drop the entry.

**Check the secret helper.** Run the script named in `oauth.clientSecretHelper` with no arguments, as the app does at each connection and each background renewal. It must write exactly `{"clientSecret": "…"}` to standard output, without extra keys or lines, and exit with code `0` within 30 seconds. It should never prompt.

**Check for a pending approval.** A helper value that arrives from a bootstrap server waits for the user's approval, except where machine-scoped device management set that server's address. `trustBootstrapDelivery` overrides this default. No approval applies to an MDM profile, the local configuration file or the Enterprise Admin Console.